**I'm looking for `input_transformations` in my Claude API responses and can't find it. Which feature do I need to enable?**

Send the beta header `thinking-binding-controls-2026-08-01`. It adds two things related to the prefix check, the test that models with preserved thinking (such as Claude Opus 5.6) run to confirm that `system`, `tools`, and earlier messages haven't changed since a thinking block was produced.

The first is the response's `input_transformations` array. The second is a request setting, `thinking.block_binding.prefix_mismatch_behavior`, which chooses what happens when a block fails the check: `"error"` or `"drop_block"`. In the Python SDK, call `client.beta.messages.create` and pass the header this way:

```python
betas=["thinking-binding-controls-2026-08-01"]
```